**Why an effort setting needs retesting on Claude Sonnet 5.6**

Carrying a level over from another model gives no guarantee of the same amount of thinking on Claude Sonnet 5.6. Run your own tasks at several levels and weigh quality against cost. If the application used to run without thinking, begin at `low`. Otherwise begin at the default, `medium`. Java and PHP code sets this through `outputConfig.effort`, C# and Go code through `OutputConfig.Effort`, and the Messages API parameter itself is `output_config.effort`:

```json
"output_config": {"effort": "medium"}
```